No inbound endpoint, only outbound HTTPS: if that describes the network setup you want for a self-hosted Claude Managed Agents (beta) worker, have it claim work by polling. A long-running process checks the queue without stopping, and Anthropic doesn't need an endpoint of yours to reach. This way of claiming work is called always-on. You can run it with the Python, TypeScript or Go SDK worker, or from the command line with the `ant` CLI worker.